**Why an agent created with `ant` can have a file name as its prompt**

A Managed Agents agent whose system prompt reads `@./prompts/researcher.txt` was probably given that value through a simple string flag. The `ant` CLI does not reliably expand `@` paths on plain scalar flags, and some forward the path untouched. Putting the field in a YAML heredoc gets the file's contents sent, while name and model stay on the command line:

```sh
ant beta:agents create --name "Researcher" --model '{id: claude-sonnet-5-6}' <<'YAML'
system: "@./prompts/researcher.txt"
YAML
```

Flags known to skip expansion include `--content` on `beta:memory-stores:memories` and `--system` on `beta:agents`.